Wei Ling is adding unit tests to an older service that looks up MCP tunnels. She needs a realistic sample response for her mock, and her invented one used plain numbers for IDs and bare dates.

The service calls Get Tunnel, the deprecated beta endpoint `GET /v1/organizations/tunnels/{tunnel_id}` of Anthropic's Admin API. Its example 200 response makes a better fixture:

```json
{
  "id": "tnl_01Hx9Kp2RtQvMn3sWbYdLcF8",
  "archived_at": "2024-11-01T23:59:27.427722Z",
  "created_at": "2024-10-30T23:58:27.427722Z",
  "display_name": "Production",
  "domain": "a1b2c3d4.tunnel.anthropic.com",
  "type": "tunnel",
  "workspace_id": "wrkspc_01AbCdEfGhJkLmNpQrStUvWx"
}
```

Here `type` is the string `"tunnel"`, the tunnel is named `"Production"`, and both IDs are strings, one beginning with `tnl_` and the other with `wrkspc_`. The timestamps include a date, a time with fractional seconds and a trailing `Z`. The fixture describes an endpoint that will be removed after a migration window, and `/v1/tunnels` on the Claude API supersedes it.